**Enabling async tools in Claude Managed Agents: does my approval logic need to change?**

*Today I collect pending calls from the `requires_action` idle event. I figured the agent always stops when it needs me.*

That assumption no longer holds with async tools. In a Claude Managed Agents (beta) session that uses them, the agent can continue working while a call waits for your answer, so the `session.status_idle` event with `requires_action` can come much later or never.

Move the logic to the tool-use events. When `agent.custom_tool_use`, `agent.tool_use`, or `agent.mcp_tool_use` arrives, check `evaluated_permission` and answer then: send a `user.tool_confirmation` for `ask`, and send a `user.custom_tool_result` after running an allowed custom tool. Revisit your reconnect code too, because the idle event's `stop_reason.event_ids` list can be incomplete in such a session. Also answer the calls in the event history that still wait for you.